A research software engineer supports a lab that is considering Anthropic's Bio-Research plugin, from the `anthropics/knowledge-work-plugins` repository. The lab already prefers a different compound database from the one the plugin sets up, and he needs to know whether adopting the plugin locks them into particular vendors.

The plugin's `CONNECTORS.md` answers this directly by calling plugins **tool-agnostic**. Workflows are described in terms of categories, such as literature, clinical trials and chemical database, and not in terms of specific products. Specific products enter in one place: the `.mcp.json` file pre-configures particular MCP servers, the integrations that link the plugin to data sources and tools. Those servers are a starting set, because any MCP server in the same category works. The lab's preferred database can therefore fill the chemical database category, provided it has an MCP server.